**Comparison: Claude and other model providers in Shortcut's testing**

Fundamental Research Labs, a research lab that aims to build more human-like AI, was two years old when Anthropic's case study profiled it. Its first commercial product, Shortcut, is an AI-powered spreadsheet tool for Excel, Google Sheets, and a standalone web and desktop app. The lab chose Shortcut's model by testing multiple providers against its own benchmark pipeline of Excel problems.

| Question | Other model providers | Claude |
|---|---|---|
| How much adaptation was needed? | Rounds of prompt engineering and benchmarking to work around model-specific behavior | None when swapping in Opus |
| What was the production outcome? | Not kept in production | Became the only model in production for Shortcut |

The small amount of adaptation was a key factor in the decision. Co-founder Nico Christie, who leads Shortcut, said, "There's very little Claude-specific prompting we have to do."

A second comparison is Shortcut's score before and after one Claude upgrade. When Anthropic released Claude Opus 4.6 in February, the team swapped it in and left its prompts unchanged.

| Stage | Benchmark score out of 10 |
|---|---|
| Before the swap | 7.29 |
| After swapping to Opus 4.6 | 8.08 |

According to the case study, the Opus 4.6 result fits a longer pattern in which each Claude model upgrade brought Shortcut measurable gains and required no engineering work. Christie sees that pattern shaping the team's roadmap: as Claude's capabilities improve, so does what Shortcut can offer its users.